Writing and maintaining clear, maintainable technical documentation for different audiences and purposes is the job of one skill in Anthropic's Engineering plugin, a software engineering plugin designed primarily for Cowork that also works in Claude Code. That skill is named `documentation`. Its definition is found at engineering/skills/documentation/SKILL.md in the GitHub repository anthropics/knowledge-work-plugins.